**Why new names in the Rust SDK begin private**

Every public name in a client library has to be supported from then on. For that reason, contributors to the Anthropic SDK for Rust are told not to expose a helper, constant or option unless users need it, and convenience does not change the answer. Leaving a name undocumented does not make it private either, since whatever is reachable without a private or internal name counts as public. The private-by-default rule is written in the CLAUDE.md file of anthropics/anthropic-sdk-rust.